An online furniture shop generates product blurbs with Claude. The developer has spent three paragraphs describing the house style in adjectives, yet the blurbs still vary in layout and voice from item to item. What fits here is few-shot prompting, also called multishot prompting: placing a few well-crafted examples of the desired output directly in the prompt.

For current Claude models, including Claude 4.6 and later models and Claude Haiku 4.5, examples are one of the most reliable ways to steer output format, tone, and structure. A handful of good ones improves both accuracy and consistency.

In practice, the developer picks 3–5 blurbs that the shop already likes, wraps each in `<example>` tags inside an outer `<examples>` tag so that Claude can tell them from the instructions, and then supplies the details of the new product.